**Q: After updating Claude Code, my requests through Google Cloud's Agent Platform just hang. A coworker on Microsoft Foundry is worried it'll hit her too. What's going on?**

Missing quota could explain it. Claude Code 2.1.354 switched Opus and Sonnet to 5.6 on Google Cloud's Agent Platform and in most Amazon Bedrock regions. With no quota for those models, requests fail or hang. The changelog's remedy is to set `ANTHROPIC_DEFAULT_OPUS_MODEL` and `ANTHROPIC_DEFAULT_SONNET_MODEL`.

Your coworker faces a related change: the same release made Sonnet 5.6 the default model on Microsoft Foundry. She needs to either deploy `claude-sonnet-5-6` or set `ANTHROPIC_DEFAULT_SONNET_MODEL` to a model she has already deployed.